**Design note: an async storytelling service on Claude Opus 5.6**

Our service is written in async Python and relays a story to the reader while the model generates it. This note records three choices about how it calls the Claude API through the Anthropic Python SDK.

*Streaming interface.* We use the `messages.stream()` helper, which is the recommended way to stream. It keeps accumulated state, offers `text_stream` for incremental text, and offers `get_final_message()` for the complete message. Since the code is asynchronous, the call goes through an async client, and both the context manager and the loop take the `async` keyword:

```python
async with async_client.messages.stream(
    model="claude-opus-5-6",
    max_tokens=64000,
    messages=[{"role": "user", "content": "Write a story"}]
) as stream:
    async for text in stream.text_stream:
        print(text, end="", flush=True)
```

In production, the `print` call gives way to whatever forwards the text to the reader.

*Thinking setting.* The request carries no `thinking` parameter, and that does not turn thinking off. On Opus 5+ and Sonnet 5+, a group that includes Claude Opus 5.6, leaving the parameter out entirely gives adaptive thinking, the mode otherwise requested with `thinking: {type: "adaptive"}`.

*Content types.* Text is one of three things that a streamed response may hold. The others are thinking blocks and tool use, and streaming code should treat each kind appropriately. For now the reader needs only the story, so `text_stream` is the interface we consume. A later feature that separates the kinds would iterate over the events themselves and branch on `event.type`. In synchronous code, that loop is written `for event in stream:`.